# Finding the right Python imports for a Claude browser driver

A developer is building a bot that checks restaurant reservation sites with Claude. She wants type hints on the class that operates her browser, but she tried importing every type from one module and her editor flags several names as missing.

The types for the beta browser toolset in the Anthropic Python SDK live in three modules. Result, state and context types come from `anthropic.tools.browser`. `ToolError`, the exception a URL policy raises to refuse an address, comes from `anthropic.tools`. The per-action input types and the tab entry type come from `anthropic.types.beta`.

```python
from anthropic.tools import ToolError
from anthropic.tools.browser import (
    BetaBrowserNavigateResult,
    BetaBrowserState,
    BetaScreenshotResult,
    BetaToolsetCallContext,
    BetaURLContext,
)
from anthropic.types.beta import (
    BetaBrowserLeftClickInput,
    BetaBrowserNavigateInput,
    BetaBrowserScreenshotInput,
    BetaBrowserStateTabEntryParam,
)
```

These imports let her annotate a `BetaAbstractBrowserToolset20260801` subclass that implements `navigate`, `screenshot`, `left_click` and `_browser_state`.